**Q: I expected one method in the C# Files API that takes a PDF plus a question and returns Claude's reply. How many round trips is it really?**

Two. `client.Files.Upload` stores the PDF and returns a `FileMetadata`. `client.Messages.Create` then refers to the file by that metadata's `ID`. Both run on Anthropic C# SDK 12.41.0 or later with no beta header, where `client` is an `AnthropicClient`:

```csharp
FileMetadata meta = await client.Files.Upload(new FileUploadParams
{
    File = new BinaryContent
    {
        Stream = File.OpenRead("doc.pdf"),
        FileName = "doc.pdf",
        ContentType = new("application/pdf"),
    },
});

var message = await client.Messages.Create(new MessageCreateParams
{
    Model = "claude-opus-5-6",
    MaxTokens = 1024,
    Messages =
    [
        new UserMessageParam
        {
            Content = new List<ContentBlockParam>
            {
                new DocumentBlockParam { Source = new FileDocumentSource { FileID = meta.ID } },
                new TextBlockParam { Text = "Summarize this document." },
            },
        },
    ],
});
```

The question goes in the second call, next to the file reference.